**The `agent-evals.yml` example workflow**

`.github/workflows/agent-evals.yml` is the example workflow for continuous evals in Anthropic's AI-native SDLC playbook. It triggers on pull requests that touch `CLAUDE.md` or `.claude/**` and on the cron schedule `0 2 * * *`. The job installs Claude Code, takes `ANTHROPIC_API_KEY` from secrets, runs Claude on the prompt in each `evals/*.json` file and passes the result to `./evals/check.sh`.

```yaml
name: Agent evals
on:
  pull_request:
    paths: ['CLAUDE.md', '.claude/**']
  schedule:
    - cron: '0 2 * * *'
jobs:
  evals:
    runs-on: ubuntu-latest
    steps:
      - uses: actions/checkout@v4
      - run: npm install -g @anthropic-ai/claude-code
      - name: Run eval suite
        env:
          ANTHROPIC_API_KEY: ${{ secrets.ANTHROPIC_API_KEY }}
        run: |
          for eval in evals/*.json; do
            claude -p "$(jq -r '.prompt' $eval)" \
              --allowedTools "Read,Edit,Bash(make test)" \
              --output-format json > result.json
            ./evals/check.sh "$eval" result.json
          done
```